The Workable MCP server links an AI assistant to Workable, and some of its tools create candidates or act on them. The Workable listing on the Claude marketplace includes the following:

```
create_candidate
create_talent_pool_candidate
move_candidate
disqualify_candidate
add_comment
add_review
```

Two names start with `create_` and two with `add_`, and the other two name the actions of moving and disqualifying a candidate. The listing's description likewise mentions moving candidates through pipeline stages and adding reviews and comments.